**Case study: one TypeScript extractor, many Claude models**

A developer wants to compare how several Claude models label product reviews. Each run uses structured outputs, which make the response follow a JSON schema, and the schema is a plain object with no Zod involved.

The first task is choosing candidates that support raw-schema structured outputs. Among Sonnet models, these are claude-sonnet-4-6, claude-sonnet-5, claude-sonnet-5-5 and claude-sonnet-5-6. The Opus choices run from claude-opus-4-5-20251101 through claude-opus-4-6, claude-opus-4-7, claude-opus-4-8, claude-opus-5 and claude-opus-5-5 to claude-opus-5-6. Haiku contributes claude-haiku-4-5-20251001 and claude-haiku-5-5. Fable adds claude-fable-5, claude-fable-5-1 and claude-fable-5-2, and Mythos adds claude-mythos-preview, claude-mythos-5, claude-mythos-5-1 and claude-mythos-5-2.

She picks three and loops over them on the Claude API:

```typescript
import { jsonSchemaOutputFormat } from "@anthropic-ai/sdk/helpers/json-schema";

const client = new Anthropic();

for (const model of ["claude-haiku-5-5", "claude-sonnet-5-6", "claude-opus-5-6"]) {
  const response = await client.messages.parse({
    model,
    max_tokens: 1024,
    messages: [{ role: "user", content: "Label this review: The kettle boils fast and looks great." }],
    output_config: {
      format: jsonSchemaOutputFormat({
        type: "object",
        properties: { product: { type: "string" }, positive: { type: "boolean" } },
        required: ["product", "positive"],
        additionalProperties: false
      } as const)
    }
  });
  if (response.parsed_output !== null) {
    console.log(model, response.parsed_output.positive);
  }
}
```

Because the schema literal ends in `as const`, TypeScript derives the type of `response.parsed_output` from it: `{ product: string; positive: boolean } | null`. The union with `null` explains the `if` guard before `.positive` is read. Had she imported the schema or generated it, the field's type would have been `unknown`.